For every Zoom SDK release that lies after the customer's current version, up to and including the target, an upgrade planner records the version, its release date and URL, any breaking or deprecated notes, and the migration actions it requires. The current version itself is left out, and the entries run from lowest version to highest. The Zoom plugin's SDK Upgrade Workflow, in anthropics/knowledge-work-plugins, calls this record the release ledger.